**`content_unavailable_reason` and future values**

`content_unavailable_reason` is a field inside `details` of a Safety Cases API (beta) message read, and it can be `null`. Anthropic can add types to it. The same holds for `actor`, the recorded sender of the flagged message, and for `read_reason`, whose types include `safeguards_review`. Code that handles these three fields should accept a type it has never seen rather than reject the read.